`required_providers` is where a configuration tells Terraform which address supplies the Anthropic Terraform provider (beta), the tool that manages Claude Platform resources as code. The entry looks like this:

```hcl
terraform {
  required_providers {
    anthropic = {
      source = "anthropics/anthropic"
    }
  }
}
```

No second official address exists. Type the value exactly, including the `s` in `anthropics`, because a provider runs with access to your Anthropic credentials and one installed from elsewhere could read them.